**Q: I assumed I'd send an Anthropic API key to list Managed Agents thread events on Amazon Bedrock. How is the request authenticated?**

The reference example for the beta List Session Thread Events endpoint uses AWS credentials and contains no Anthropic API key. It targets the regional host `https://bedrock.$AWS_REGION.amazonaws.com` and authenticates with three curl options:

```bash
--aws-sigv4 "aws:amz:$AWS_REGION:bedrock" \
--user "$AWS_ACCESS_KEY_ID:$AWS_SECRET_ACCESS_KEY" \
-H "x-amz-security-token: $AWS_SESSION_TOKEN"
```

The first option signs the request with AWS SigV4 for your region and the `bedrock` service. The `--user` option supplies the access key ID and secret access key, joined by a colon. The session token travels in the `x-amz-security-token` header. `$AWS_REGION` appears in both the hostname and the signing string.